**The `permission_policy` field of a Managed Agents custom tool**

`permission_policy` is a field on a custom tool definition in Claude Managed Agents, where a custom tool is one that your application executes. It sits beside `input_schema`, and each custom tool takes its own. Three values exist: `always_allow`, which is the default, `always_ask`, and `auto`. This definition selects `auto`:

```json
{
  "type": "custom",
  "name": "get_weather",
  "description": "Fetch current weather for a city.",
  "input_schema": {
    "type": "object",
    "properties": { "city": { "type": "string" } },
    "required": ["city"]
  },
  "permission_policy": { "type": "auto" }
}
```